**NightVision plugin: which scan outputs can it read, and does it point to the code at fault?**

The Scan Triage skill in the NightVision plugin, listed in the Claude plugin marketplace, interprets scan results from two engines, ZAP and Nuclei. It accepts those results in either SARIF or CSV format. It does point to the code: Scan Triage pinpoints vulnerable code using Code Traceback annotations. To use the skill, invoke `/scan-triage` directly or give a prompt such as "Triage the results from my latest NightVision scan".